Consecutive `tool_use` blocks collapse into a single position when the Claude API counts the 20-block lookback window of prompt caching, the range it searches backward from a `cache_control` breakpoint for an earlier cache entry. An unbroken run of `tool_result` blocks is likewise counted once. As a result, a turn containing many parallel tool calls does not, by itself, push the previous request's entry out of the window. This counting rule is stated for the Claude API.